**How do I look up the request block for one specific connector, and which ID goes in the URL?**

Call `GET /v1/organizations/connector_request_blocks/{directory_connector_id}`. A block marks a connector that your organization has barred from member requests, and the path without the ID lists all of them.

The value to supply is the `directory_connector.id` found on the block or request. A connector's own `id` is the wrong value here, since it belongs in `{connector_id}` paths. The `connector_requests` paths follow the same rule as the block paths.

These endpoints are part of the Admin API's Connectors API, in beta for Claude Enterprise and unavailable with HIPAA readiness enabled. Send `anthropic-beta: ce-connectors-2026-09-16`, or you get a 404. Reads work with a Compliance Access Key holding `read:compliance_org_data` while the Compliance API is on.